A platform engineer at a logistics firm is scripting storage setup for many Claude workspaces. Her script has registered an Amazon S3 bucket through the Admin API, and she is now hunting for a call that returns the file that builds the AWS resources.

With customer-owned storage in Enterprise Frontier Safeguards (beta), which keeps a workspace's Sealed Safety Data in your own bucket, the Admin API handles most steps, but the setup file still comes from the Claude Console. An Organization Admin fetches it:

1. Open the [Data retention](https://platform.claude.com/data-controls/retention) page and select **Organization** at the top.
2. Click **Finish setup** beside the registered bucket.
3. Stop at **Create in AWS** and take the file and its commands, which carry your values.

Running that file is one option. She can also create the same resources another way, provided that they match the file.